**A preserved status code is not enough for Claude Code to recover**

Suppose an LLM gateway passes along the `400` status from the model provider behind it but replaces the body with a custom error envelope. Claude Code then loses its recovery path, since most of its automatic retries are triggered by the provider's wording rather than by the status alone. Operators have two ways to keep the retries working. They can forward the error response body exactly as received, or they can make the envelope's message carry a stable token that begins with `capability_rejected:`.